**How to limit where `web_fetch` gets its URLs in `anthropic_beta_bedrock_agent`**

In the Anthropic Terraform provider (public beta), the `anthropic_beta_bedrock_agent` resource defines a Managed Agents agent on Amazon Bedrock. The attribute `url_sources`, under `tools.agent_toolset_20260401.configs.web_fetch`, sets where fetchable URLs may come from. The steps below let web search results supply URLs and stop user messages from doing so.

1. **Choose the contributing server tools.** `server_tool_results` decides which results of `web_search` and `web_fetch` contribute URLs that may be fetched. It accepts `all` (the default), `none`, an `only` list or an `except` list. Under `only`, the `tools` list names the tools whose results contribute. It takes between 1 and 128 entries, and no two may share a name.

2. **Write each name exactly.** Every entry in `only.tools` or `except.tools` requires a `name` string, which must be "web_search" or "web_fetch". The comparison is exact, so upper and lower case letters count as different.

3. **Decide on user messages.** `user_input` sets whether URLs in the text of user messages may be fetched. Its options are `all` (the default) and `none`. It has no `only` or `except` form.

This fragment belongs inside the `web_fetch` config:

```terraform
url_sources = {
  server_tool_results = {
    only = { tools = [{ name = "web_search" }] }
  }
  user_input = { none = {} }
}
```

To allow no server tool's results at all, do not leave `only.tools` empty, because an empty list is rejected. Use the `none` option:

```terraform
server_tool_results = { none = {} }
```